**Q: Hi all! I tend to ramble, and the summary for my Agent Skill is turning into an essay. How long can that field be, and could I just leave it blank and fill it in later?**

The field you mean is `description`, in the YAML frontmatter of the Skill's `SKILL.md` file. It has three validation rules:

1. It can hold a maximum of 1,024 characters.
2. It must be non-empty, so leaving it blank is not an option.
3. It may not contain XML tags.

Note that the limit counts characters, not words or tokens. Trim the essay to what the Skill does and when to use it, and write it without XML markup. Longer guidance belongs in the `SKILL.md` body or in separate files.